Site managers keep one conversation open for a whole building project, and a construction scheduling assistant keeps outgrowing its context. Its schedule recalculations are async tool calls on the Claude Messages API: first answered with `status: "running"`, then completed by a late result.

The supported way to shrink such a conversation is compaction at a token threshold, the `compact_20260112` edit. It isn't the `compaction` parameter (compaction on demand), which returns a 400 error once `messages` has a running or late result.

Inspect each `compaction` block before deleting history. If its `content` is `null`, no summary was generated. The API ignores the block and nothing is compacted, so keep the original messages. Even when the block has a summary, keep the earlier messages if an async call was still running at it. Requests that send `thread` have further limits to check.